Kwame appended a newer Opus to the bottom of his company's model list, below the older one, and a developer reports that sessions still open on the old version.

Order matters in the Claude apps gateway's `models` block in `gateway.yaml`. When the block lists an Opus, developers on Claude Code v2.1.352 or later get the newest one listed by its built-in ID, counting from Opus 4.7 on. Newer versions have to come first in the list, or Claude Code can skip them. Sonnet follows the same rules from Sonnet 4.6 on.

Kwame moves the newer entry above the older one. If the starting model still differs from what he expects, three other things can change it: a configured default model, a managed policy, or an upstream's own `models` list.